Two developers of a bike-share repair dispatcher disagree over lunch. One reasons that only the calls carrying conversations have special data terms, and that the calls for agents and environments are treated differently. The other suspects all of them share the same terms.

The second developer is right. Their dispatcher runs on Claude Managed Agents (beta), and its data handling statuses cover three endpoints alike:

- `/v1/agents`
- `/v1/sessions`
- `/v1/environments`

None of the three is eligible for HIPAA, and that ineligibility extends to all Managed Agents sub-features. None is eligible for zero data retention (ZDR) either, with a single exception: self-hosted Managed Agents under Legacy ZDR. Sessions are stateful resources, and their transcripts persist until you delete them. The statuses are stated for the three paths together, so `/v1/agents` and `/v1/environments` get no separate terms from `/v1/sessions`.